A team running a dashboard-auditing tool asks Claude to find every chart legend and axis label in a screenshot. The answers arrive as sentences, so the team wrote regular expressions to fish the numbers out, and those expressions need a patch whenever the wording shifts.

Structured outputs on Claude Platform remove the need for that parser. With this feature the developer defines a schema, and Claude's image coordinates come back as machine-readable JSON instead of prose. A suitable schema describes an object that holds one `[x1, y1, x2, y2]` array for each detected element, where `x1, y1` is the top-left corner and `x2, y2` is the bottom-right corner.

The prompt should still ask explicitly for pixel coordinates, since Claude works best with absolute pixels. The numbers in the JSON are positions in the image after Claude's resizing, so the team pre-resizes its screenshots or rescales the values.